Suppose an application puts a long document, around 50KB of text, into the `system` prompt and sends it to the Claude API with every user question. The document stays the same while the questions change, so the same context is transmitted many times. Prompt caching is the feature built for this pattern. It makes the repeated part cheaper on requests after the first, and TypeScript SDK code turns it on with `cache_control`.